**Alerts, Dashboards and Insights Compared in the Sumo Logic Plugin for Claude**

The Sumo Logic plugin in the Claude marketplace handles alerts, dashboards and security insights with separate groups of tools. The groups differ in how items are found and in what can be changed.

| | Alerts | Dashboards | Security insights |
|---|---|---|---|
| Capability | Alerts | Dashboards | Cloud SIEM |
| Operations | Search, retrieve | Create, retrieve, list, update | List, investigate, update status and assignee |
| Criteria named | Status, severity, monitor name | None named | Severity, entity, status |
| Tools | 2 | 4 | 5 |

Alerts have the smallest group. The tool `alerts___alertsSearch` searches them and `alerts___alertsReadById` retrieves one, and both are reading operations.

Dashboards are the only one of the three that the plugin is listed as creating. The four operations map to `dashboards___createDashboard`, `dashboards___getDashboard`, `dashboards___listDashboards` and `dashboards___updateDashboard`.

Insights belong to Cloud SIEM (security information and event management). They are read with `insights___getAllInsights`, `insights___getInsight` and `insights___getInsights`, and two of their properties can be changed, using `insights___updateInsightStatus` for status and `insights___updateInsightAssignee` for the assignee.

Alerts and insights share two criteria, status and severity. The third criterion separates them: alerts can also be found by monitor name, while insights can also be found by entity.